**Q: A prospect has a signed deal with us and is a well-known public company, but it resells what it gets through our API access. Can it apply for ZDR?**

A: No. A company that buys API access from you, which has a `passthrough` user profile on Claude Platform, can't get zero data retention (ZDR) through the end-customer application. Two of three conditions aren't enough either, because an applicant has to meet all of them. It must be an established company that Anthropic can verify from public records. It must hold a direct agreement with you. And it must use your product for its own internal business use. Your prospect meets the first two, but buying API access from you rules out this route.